Whoever processes transactions in an account should not also be the one who reconciles it. Each finished reconciliation should also show who prepared it, who reviewed it and its date, and should clearly explain all of its reconciling items. The first rule is named "Segregation" and the second "Documentation" in the list of best practices given by the reconciliation skill in the finance plugin of Anthropic's knowledge-work-plugins repository.